Retrying after a server tool has run executes that tool a second time and bills it again. This matters in server-side fallback (beta) on the Claude API, when the requested or a fallback model is later than Claude 5.5 and a refusal follows JSON output that missed the schema. A retry with the refusal's token can fail with a 400. Pass that error to the caller if a server tool ran; otherwise resend with the token omitted. Had the mismatched output been a tool call, there would be nothing to redeem, as that refusal comes without a fallback credit token.